**`MessageCreateParams.Speed` (Claude API, C# SDK)**

`MessageCreateParams.Speed` enables fast mode when it is given `Speed.Fast`. The request is sent with `client.Messages.Create`, the non-beta path, so both `MessageCreateParams` and `Speed` come from the `Anthropic.Models.Messages` namespace. A type named `Speed` also exists in `Anthropic.Models.Beta.Messages`; the non-beta one matches this call. The example targets `claude-opus-5-5`.

```csharp
var response = await client.Messages.Create(new MessageCreateParams {
    Model = "claude-opus-5-5",
    MaxTokens = 4096,
    Speed = Speed.Fast,
    Messages = [new UserMessageParam { Content = "Hello" }],
});
```